# Worked Example: Clearing Error C3668 in a Zoom Windows SDK App

A C++ app built on the Zoom Windows Meeting SDK declares an event handler and the compiler stops with this message:

```
Error C3668: method with override specifier 'override' did not override any base class methods
```

The build-errors guide in the Zoom plugin, a Claude plugin for Zoom integrations published in Anthropic's knowledge-work-plugins repository, gives two causes. Either the method's signature differs from the base class, or the method does not exist in the SDK interface, which usually comes from conditional compilation (code included only when a preprocessor symbol is defined).

**Step 1: look for a platform guard.** The guide's example is this declaration, which fails whenever `WIN32` is not defined:

```cpp
void onNotificationServiceStatus(...) override;
```

The fix is to mirror the SDK's own conditional compilation:

```cpp
#if defined(WIN32)
void onNotificationServiceStatus(...) override;
#endif
```

**Step 2: compare the signature.** If the method does exist, the override has to match the base class exactly in its parameter types and its `const` qualifiers. Parameter names are free. An override of `onMeetingParameterNotification(const MeetingParameter* param)` may rename `param`, but it cannot drop the `const`.

**Step 3: read the headers of the installed version.** The guide warns that different SDK versions may require different methods, so the headers shipped with the version in use are the ones to check. One command lists the pure virtual methods, the ones marked `= 0`, in the meeting service header:

```bash
grep "= 0" SDK/x64/h/meeting_service_interface.h
```